**Bedrock has no Claude workspaces, so what is a resumption token tied to there? And will enabling the feature give me message threads?**

On Amazon Bedrock (`bedrock-mantle` and `bedrock-runtime`), the AWS account takes the place of the organization and workspace. Only the account that received a resumption token, the value that continues a stopped turn, can use it.

Message threads are not available on Bedrock, with or without Resumable Messages, so turning it on changes nothing for them. Batch inference jobs are excluded as well: a request in one doesn't get a resumption token and can't send one. The feature is in beta (header `resumption-2026-10-08`) and isn't available in AWS GovCloud.